`approve_each_round`, a key in `_state.json`, selects between the two ways an eval hill-climbing loop applies its edits to a Claude-powered app. Such a loop changes the codebase each round and reruns a fixed eval. By default the change is applied and the user reviews the result afterward. In the alternative mode, the user sees the round's diff and answers yes or no before the round runs. A state file for the default mode contains:

```json
{ "approve_each_round": false }
```